**`served_version_pinned` flipped to `true` and I never touched it**

*Our script only reads plugins through the Claude Enterprise Plugins API. What set this flag, and can I send `false`?*

Your script is not the only thing that can pin. An organization-owned plugin becomes pinned to a version in three ways: someone chooses the version with `POST /v1/organizations/plugins/{plugin_id}`, an administrator chooses it in claude.ai, or a member or administrator publishes a version into the plugin and the publish goes through. With a read-only script, a colleague or another integration did one of these.

You cannot switch it back, because a pinned plugin can never be unpinned. The pin can move, though: any of the three actions pins the plugin again, either to the same version or to a different one.